Staging turned red an hour after a veterinary clinic software company pointed its discharge-note writer at a newer model. The only edit was the model ID, now `claude-sonnet-5`, yet every call to the Claude API came back with status 400.

Claude Sonnet 5, launched June 30, 2026, introduced two ways for an older request to earn that error, and the engineer should search the request builder for both:

1. Manual extended thinking, the fixed reasoning budget written as `thinking: {type: "enabled", budget_tokens: N}`. It was removed on Claude Sonnet 5.
2. A non-default value for any of the sampling parameters `temperature`, `top_p` or `top_k`.

Either one alone was enough to get a 400, so fixing just the first could leave the note writer broken. The engineer deletes the manual thinking block and stops sending custom values for all three sampling parameters.